Three moments in Claude Code each trigger a hook, meaning a component that runs at a specific point, in one governance plugin from the Claude marketplace. When a session starts, the SessionStart hook runs. Ahead of a tool call it is PreToolUse, and once the tool call is over it is PostToolUse. The plugin that ships this set of three hooks is Sosa Governor.